**How should I word things so that Claude checks in with the user more during an agent run?**

Put the request in the system prompt and be specific about timing. Progress updates, Claude's short notes between tool calls, are shown through a Messages API beta (`thinking-display-updates-2026-08-18`, with `thinking.display` set to `"updates"`). Name the moments you want one, such as before the first tool call and at the end. A Python example:

```python
system="Before each tool call, say what you found and what comes next."
```

The instruction is worth including because supported models such as Claude Opus 5.6 write fewer updates at higher effort levels and in long chains of tool calls. If a turn stays quiet anyway, send a turn-scoped system message that asks for an update.